Offering Claude Code in a product means preinstalling or running it in a customer's own products or services, such as hosted sandboxes or other agent infrastructure. Unless the customer and Anthropic have mutually agreed otherwise, doing so requires agreeing to Anthropic's Commercial Terms of Service and complying with two conditions. First, the Claude Code binary must not be modified. Second, the customer may not pay for, resell, or intermediate Claude usage on behalf of its end users.